Up to $200,000 USD of Claude API spending in a calendar month fits under the largest of the three tier caps, the one belonging to the Scale tier; Start and Build are capped lower. Another arrangement has no monthly spend cap at all, and its limits are worked out between the organization and its account team. That arrangement is the Custom tier.